`claudeAiImport`, a Claude Desktop managed configuration key, changed in v5.11492.0 (2026-11-12). With its `automatic3pImport` option, most Cowork and Chat sessions copied by that version or a later one continued with no prompt to confirm. A scheduled task set to Auto or to Skip all approvals arrived on Auto, subject to `autoModeEnabled`. For a Cowork task, that key had to be set to `true`. For a Code task, it only had to be anything other than `false`, including unset.